An electric-vehicle charging network is changing carriers, so 260 of its 400 permitted site networks for Claude get new addresses. One write with everything swapped fails with 400 `ip_allowlist_too_many_changes`. The Admin API's IP allowlist endpoint (beta) allows 450 changes per request, and every added range and every removed range counts as one, so this swap is 520.

The edit has to be split: read the list, send up to 450 changes with additions ahead of the removals they replace, then continue from each response. With the Python SDK, which sends the beta header itself:

```python
client = anthropic.Anthropic()

allowlist = client.beta.organization.ip_allowlist.retrieve()

# new_ranges: the 260 ranges to add
allowlist = client.beta.organization.ip_allowlist.update(
    ip_ranges=allowlist.ip_ranges + new_ranges,
    ip_ranges_version=allowlist.ip_ranges_version,
)
```

A later request removes the 260 old ranges, using the version just returned. Each saved list takes effect, so each one must keep the caller's own address.